The ownership sentence ("You are the owner and long-term maintainer of this codebase, and its design is up to you") should be left out of a Claude Fable 5.2 prompt when the user owns the code and wants it changed as little as possible. A rule that limits scope doesn't cancel it. Anthropic placed "No drive-by refactors, renames or cleanups" earlier in the same prompt, and the model still consolidated duplicated code in more than half of runs.